**Need the full set of Zoom endpoints for IM directory groups, including membership.**

The IM Groups tag of the Zoom Team Chat API has eight operations for IM directory groups, per the Zoom plugin's `team-chat.md` reference in anthropics/knowledge-work-plugins. Paths are relative to `https://api.zoom.us/v2`.

| Method | Endpoint | Action | Operation ID |
|---|---|---|---|
| GET | `/im/groups` | List groups | `imGroups` |
| POST | `/im/groups` | Create a group | `imGroupCreate` |
| GET | `/im/groups/{groupId}` | Retrieve a group | `imGroup` |
| PATCH | `/im/groups/{groupId}` | Update a group | `imGroupUpdate` |
| DELETE | `/im/groups/{groupId}` | Delete a group | `imGroupDelete` |
| GET | `/im/groups/{groupId}/members` | List members | `imGroupMembers` |
| POST | `/im/groups/{groupId}/members` | Add members | `imGroupMembersCreate` |
| DELETE | `/im/groups/{groupId}/members/{memberId}` | Delete a member | `imGroupMembersDelete` |